**Is Claude Managed Agents covered by ZDR or a HIPAA BAA?**

I assumed Zero Data Retention and BAA coverage extend to every Claude Platform feature. Do they apply to Managed Agents?

**Answer:** Currently they do not, with one exception. Claude Managed Agents (beta) is not eligible for HIPAA Business Associate Agreement (BAA) coverage, and it is not eligible for Zero Data Retention (ZDR).

The exception concerns ZDR only: self-hosted Managed Agents is eligible under Legacy ZDR.

Keep in mind how the product stores data. Sessions are stateful resources, and their transcripts persist until you delete them. Archiving a session keeps its history, so deletion is the step that removes a transcript.